**Redirected OAuth requests for MCP servers in Claude Code**

A redirect from an OAuth endpoint can cause Claude Code to halt an OAuth request made for an MCP server. When the request is sent on to another address, the message notes that such requests can hold secrets:

```text
Stopped an OAuth request, which can hold secrets: https://auth.example.com redirected it to https://other.example.com. Ask the owner of https://auth.example.com to remove that redirect.
```

When the endpoint redirects over 5 times, the `Stopped an OAuth request` message takes its second wording:

```text
Stopped an OAuth request: https://auth.example.com redirected it more than 5 times. Ask the owner of https://auth.example.com to fix those redirects.
```